**Sorting a support bot's tools before the first request**

A support bot on the Claude Messages API has a search tool used immediately, a refund tool unlocked after escalation, and per-customer tools generated during the chat. Search and refund both exist on day one, so both are declared in `tools`. Refund gets `defer_loading: true` and is surfaced later by a `tool_addition` reference. The generated tools can't be declared in advance, and neither can a schema revised mid-chat. Those are the cases for `tool_definition`, the by-value form available in beta with the `inline-tools-2026-09-15` header.